# Memo to the newsletter team: sourcing for summaries built on Claude web fetch

Our article summaries come from `claude-opus-5-6` through the Messages API, using the web fetch tool to read each linked page. Two features are shipping, and they call for different handling of citations.

**First, the engineering fix.** Early drafts had no citations because we assumed that web fetch behaves like web search, where citations are always on. Web fetch leaves them off by default. The tool definition now opts in, which allows Claude to cite particular passages:

```json
{
  "type": "web_fetch_20250910",
  "name": "web_fetch",
  "citations": { "enabled": true }
}
```

**What we get back.** A text block can now carry a `citations` array. For a fetched text document, each entry looks like this:

```json
{
  "type": "char_location",
  "document_index": 0,
  "document_title": "Article Title",
  "start_char_index": 1234,
  "end_char_index": 1456,
  "cited_text": "Artificial intelligence is poised to revolutionize healthcare delivery..."
}
```

The index and title identify the document, the two character positions bound the passage, and `cited_text` gives the quotation. Design can use the title as a label and the quotation as hover text.

**Feature A: instant summaries.** Readers paste a link and see the API output untouched. Output displayed directly to end users should include citations to the original source, so these are always shown.

**Feature B: the weekly digest.** Editors reword the summaries and merge them with their own commentary. That is modified output, since it is both reprocessed and combined with our material. How citations appear in the digest is decided in consultation with our legal team, so please book that conversation before finalizing the layout.